**Q: Outside counsel emailed me about a regulatory development that none of my feeds carry. Can the regulatory-legal plugin still do anything with it?**

Yes, paste it in. The regulatory-legal plugin in Anthropic's claude-for-legal repository has a manual-entry fallback for items you come across in a legal news service, a newsletter or a note from outside counsel. The plugin diffs the pasted item against your policies and tracks any gaps it finds. No feed subscription is needed for this to work. During setup, the `/regulatory-legal:cold-start-interview` skill explains the option and records in the config that manual entry is enabled, with a line like this:

```markdown
**Manual entry:** Enabled — paste any regulatory development to trigger diff + gap tracking.
```